**Q: Pretty sure the Zoom web SDK wants `passWord` with a capital W when joining. Same in Component View?**

No. In Zoom Meeting SDK Component View for the web, the field passed to `client.join` is `password`, all lowercase, not `passWord`. The "Custom Meeting UI (Web)" guide in the Zoom plugin, a partner-built plugin in anthropics/knowledge-work-plugins, lists using the wrong password field name for the view as a common failure point. Its example joins like this:

```javascript
await client.join({
  signature,
  sdkKey,
  meetingNumber,
  userName,
  password,
});
```

The guide states the lowercase spelling specifically for Component View, so check the name in your join call if your code uses that view.